**Replacing a fixed gateway key in the settings file**

An insurance claims assistant runs on a self-hosted Claude Managed Agents server, which reads one long-lived gateway key from an environment variable. The platform team is moving the model gateway to expiring tokens and asks the developer to update the configuration.

The change is to swap the `credentials` block for one that uses the `oauth_exchange` supplier:

```yaml
inference:
  credentials:
    supplier: oauth_exchange
    assertion:
      url: "https://app.example.com/assertion"
      auth: { type: mtls, cert_file: /etc/callback/client.pem, key_file: /etc/callback/client.key }
    exchange:
      token_url: "https://login.example.com/oauth2/token"
      grant_type: "urn:ietf:params:oauth:grant-type:jwt-bearer"
```

The `assertion` part points to an HTTP callback that the developer builds, which returns a signed statement, usually a JWT. Here the server proves its identity to that callback with a client certificate. The `exchange` part names the OAuth token endpoint where the server turns the statement into an access token for the gateway. Restart the servers after saving the file.